Post-turn reasoning, the additional thinking Claude Opus 4.8 does after user turns, has a benefit and a price in long interactive coding sessions. On the benefit side, it can improve long-horizon coherence, instruction following, and coding capabilities. On the cost side, it comes with more token usage. The improvements are possible rather than guaranteed, and both sides matter when designing a multi-turn coding product.